**Q: A colleague wants to prune Docker volumes on our Claude Managed Agents host, and I want to run the workspace cleanup. Who's right? It's self-hosted on Compose, and space is low.**

You are. Pruning volumes can delete the files of sessions that are still live. The cleanup command targets only sessions that are archived or past the idle limit:

```bash
docker compose exec sandbox cma-clean-workspaces now
```

Run it from the directory that holds `docker-compose.yml`, after copying the files that you need and archiving finished sessions, because the deletion is permanent. One condition applies: this route is for a disk that still has some room. Once the disk is completely full, follow the manual recovery, in which you stop a session's container, delete its volume by hand and restart PostgreSQL.